**Character set of `allowed_domains` and `blocked_domains` entries**

Entries in `allowed_domains` and `blocked_domains` must be ASCII when set on the `web_search` or `web_fetch` tool of a Claude Managed Agents (beta) agent toolset. An internationalized domain name therefore goes in its `xn--` (Punycode) form. The Messages API web tools are more lenient about the same fields: they accept Unicode entries, although the Messages API recommends against using them.